**Design note: changing credentials in a Claude Desktop bootstrap deployment**

Two credentials can be involved when Claude Desktop fetches configuration from a bootstrap server (the organization's HTTPS endpoint for per-user settings): the one the app sends in its request, and any credential the server returns in its response. They tolerate change differently.

**Request side.** `bootstrapHeadersHelper`, a string key introduced in version 1.32885.1, holds an absolute path to an executable. Claude Desktop runs it with no arguments and expects a JSON object of request headers, such as `{"Authorization": "Bearer …"}`. The output is reused for a few minutes, so a newly issued value may not be sent straight away. Helper headers override same-named entries in the static `bootstrapHeaders`. If `bootstrapOidc` is not set, these headers alone authenticate the fetch and no per-user sign-in is required. Should a per-user sign-in also run, its token wins the `Authorization` header.

**Response side.** Responses need to be stable between requests. A running app re-checks the server in the background, every 10 minutes by default (`configRecheckIntervalMinutes`), and acts on a changed response once two re-checks in a row agree. The comparison disregards a change limited to `expiresAt`, so a server may vary that field alone without the response counting as new.

**Rejected option: a new credential in every response.** No two re-checks would match. Running apps would show no restart prompt and would apply none of the server's changes until relaunch, and `main.log` would record:

```
served configuration changed again before it was confirmed
```

**Decision.** The server returns identical values for a user until an intended change is made, and then keeps the new values steady so that two consecutive re-checks can confirm them.